**Redis Development (Claude plugin marketplace)**

Redis Development is a plugin listed in the Claude plugin marketplace under the slug `redis-development`. It provides best practices for developing with Redis. The plugin's listing names five areas that this guidance covers: data structures, the query engine, vector search, caching, and performance optimization. Its marketplace page is at https://claude.com/marketplace/plugins/redis-development.